The `id` field in the response of the Claude API's Delete chat compliance endpoint, `DELETE /v1/compliance/apps/chats/{claude_chat_id}`, is deprecated. It is a string, and its value always matches the response's `claude_chat_id` field, which holds the ID of the deleted Claude chat. Code that handles this response should read `claude_chat_id` in place of `id`.